**Can a project report request simply be too big?**

*My small test worked. The real request, with more groupings and a longer filter, gets a `400`.*

It can, in two ways, for the Usage and Cost Analytics API's beta reports by project or project tag (beta header `analytics-usage-cost-2026-08-24`).

One is grouping. If the request breaks a limit on grouping by project or project tag, the error message states that limit, so read it and change the request to fit.

The other is filtering. A request that filters by more than 20 tag values in total is rejected: 20 values fit, and 21 don't. Count all the tag values in the request together, and send fewer in each request.